**Making the second turn run on the new model (TypeScript)**

For a second prompt to run on `claude-opus-5` in `acceptEdits` permission mode, it has to wait until the switch is done. The TypeScript Claude Agent SDK handles this with streaming input: the prompt stream pauses on a promise, which you resolve once the first turn's `result` message has arrived and both setters have been awaited. Each assistant message records the answering model at `message.message.model`. The stream is an async generator of `SDKUserMessage` objects, and the setters are `session.setModel()` and `session.setPermissionMode()`.

```typescript
import { query, type SDKUserMessage } from "@anthropic-ai/claude-agent-sdk";

const userMessage = (text: string): SDKUserMessage => ({
  type: "user",
  message: { role: "user", content: text },
  parent_tool_use_id: null,
});

let release!: () => void;
const gate = new Promise<void>((resolve) => {
  release = resolve;
});

async function* prompts(): AsyncGenerator<SDKUserMessage, void> {
  yield userMessage("Reply with exactly: ready");
  await gate;
  yield userMessage("Reply with exactly: done");
}

const session = query({ prompt: prompts(), options: { model: "claude-sonnet-5" } });

let results = 0;
for await (const message of session) {
  if (message.type === "assistant") console.log(message.message.model);
  if (message.type === "result") {
    results += 1;
    if (results > 1) break;
    await session.setModel("claude-opus-5");
    await session.setPermissionMode("acceptEdits");
    release();
  }
}
```